**Every account gets enforcement on these Claude models**

No account is exempt, and a mismatch cannot simply be recorded, when a rewritten conversation with stale `thinking` blocks reaches one of the 5.6 models, Claude Mythos 5.2 or Claude Fable 5.2. Claude Mythos 5.1 has a slightly different rule: enforcement is its default. The mechanism in each case is the Claude API's preserved-thinking check, which verifies that a replayed block still matches the conversation it came from and, where enforced, answers a mismatch with a 400 by default.